Recovery checks for a tripped Inference hooks circuit breaker (Claude Enterprise) start 3 minutes after the trip. Anthropic then sends your AI security server a background test request at most about once per minute, independent of any user request. The checks go on until the server returns a valid allow or deny verdict, provided no Inference hooks setting has changed since the trip. Because the test request is a prompt, a server built only for file checks (beta) has to answer it as well.